Sunday evenings are when a fitness-coaching app produces next week's workout plans. The prompts are a few lines about each member, but the plans that come back from the Claude API run long. The team suspects that the amount of generated text is what will hit a ceiling first, and nobody has numbers to confirm it.

The numbers are on the **Usage** page of the Claude Console, in the chart named **Rate Limit - Output Tokens**. For a given rate limit, such as the one for the model that writes the plans, it displays two things: the hourly maximum output tokens per minute, and the current output tokens per minute rate limit.

Output tokens are the tokens that the model generates. By comparing the Sunday-evening hourly maximum with the limit, the team sees how much headroom remains and what output limit would be worth requesting.